Who confirms that a race condition reported by a reviewer subagent is real? In the engineering-team pattern for Claude Managed Agents (beta) multiagent sessions, the agent that requested the review does. It looks at the code behind each finding, applies the fix, has the test writer re-run, and holds on to design choices and the closing summary. That agent is the lead, and its `system` prompt assigns these duties:

```
Merge and de-duplicate the reviewers' findings, check each against the code before acting on it, fix, and have Test writer re-run. Keep design decisions and the final summary for yourself.
```